Building a table of threads for a Claude Managed Agents (beta) session means planning for empty cells. A column for the workflow run stays null unless the thread belongs to a dynamic workflow run (many-piece work that the agent starts), because that is the only case where `workflow_run_id` is set. Columns drawn from `stats` or `usage` can be blank too, as both are optional. The remaining columns come from `id`, `status`, `agent`, `parent_thread_id` and `archived_at`. These fields together form the `SessionThread` object.